Spring bookings are pouring in at a landscaping firm whose quote generator runs on Claude Platform on AWS. The team lead wants a contractor to ask for more capacity and needs to know which permissions to grant first.

On Claude Platform on AWS, the control is the **Request higher limits** button on the Rate limits page of the Claude Console. It serves for both rate limits and the spend cap. **Request tier increase** is not the button used on this platform.

Whoever presses it needs permissions in two places. In the Claude Console, the person must hold the Admin role. In IAM, the person must have both of these actions:

```
ListAccountRateLimitIncreaseRequests
CreateAccountRateLimitIncreaseRequest
```

The Admin role alone isn't enough, and neither are the IAM actions alone, so the lead has to arrange both or hand the request to someone who already has them.